**Q: Just checking: for the computer-use-best-practices quickstart, I can export my API key in the shell and not bother with a `.env` file, correct?**

Correct. The computer-use-best-practices quickstart in anthropics/claude-quickstarts accepts the API key in either of two ways. One is an exported `ANTHROPIC_API_KEY` environment variable. The other is a `.env` file at the repo root, which you create by copying `.env.example` and then editing the copy to add your key. The README shows both options together:

```bash
cp .env.example .env  # then edit .env
# or: export ANTHROPIC_API_KEY=...
```

Only one of the two methods is needed.